# Code review: a storage monitor for Google-managed data controls

This bash script watches customer-owned storage, the end customer's per-region Cloud Storage buckets for Claude on Google Cloud's Agent Platform. It calls the Claude API's Get Google-Managed Data Controls endpoint.

```bash
curl -s https://api.anthropic.com/v1/user_profiles/$USER_PROFILE_ID/providers/google/data_controls \
    -H 'anthropic-version: 2026-10-21' \
    -H 'anthropic-beta: user-profiles-2026-09-04,google-managed-data-controls-2026-09-01' \
    -H "Authorization: Bearer $ANTHROPIC_API_KEY" > controls.json

[ "$(jq -r .updated_at controls.json)" = "$LAST_SEEN" ] && exit 0
jq '.storage.status // {} | to_entries[] | select(.value.type != "active")' controls.json
```

**The request is correct.** The endpoint is in beta and requires `google-managed-data-controls-2026-09-01` in `anthropic-beta`, which the script sends.

**The early exit misses suspensions.** The RFC 3339 timestamp `updated_at` records when an update last changed a control or a region's status last changed, with three exclusions: a region that starts or stops reading `suspended`, a change to `last_checked_at` alone, and the removal of a retired entry. A `suspended` storage status means that Anthropic has withdrawn or paused its approval of customer-owned storage for the profile, so the region does not apply the control. The script can skip that event entirely. Remove the `updated_at` comparison.

**The filter hides problems in active regions.** An `active` region can still report failed checks, because its `failed_checks` array lists what the latest reported daily verification failed. The array is empty when that verification passed.

**Suggested replacement for the last two lines:**

```bash
jq '.storage.status // {} | to_entries[]
    | select(.value.type != "active" or (.value.failed_checks | length > 0))' controls.json
```